# Questions and Answers: Which Files Does `modernize-status` Examine?

The Code Modernization plugin for Claude Code includes `modernize-status`, a command that reports where a system's modernization stands by inspecting the files each stage leaves behind.

**What shows that the early stages have run?**
`INTENT.md` holds what the person wants and comes from `/code-modernization:modernize`. `PREFLIGHT.md` belongs to preflight, where status also checks where `legacy/$system` points and whether that directory exists. Assess is represented by `ASSESSMENT.md` and `ARCHITECTURE.mmd`; map by `topology.json`, `TOPOLOGY.html`, `*.mmd` and `extract_topology.*`; extract-rules by `BUSINESS_RULES.md` and `DATA_OBJECTS.md`.

**Does an equivalence run with no differences always pass?**
No. `EQUIVALENCE.json` records how many cases were executed, how many were the same and how many differed. Zero executed cases is treated as a failure, just as any differing or missing case is.

**Which files must stay out of git?**
`SECRETS.local.md` and anything matching `*.local.patch`. The command asks whether `analysis/.gitignore` exists and covers both, which `git check-ignore` tests in a git repository.

**Is an ignore rule the whole check?**
It is not. If `SECRETS.local.md` exists, Claude also confirms that it is not tracked, meaning `git ls-files --error-unmatch` should fail, and that it never entered history, meaning `git log --all --oneline -- <path>` should be empty.

**What happens if the secrets file was tracked or committed?**
The command directs Claude to state the problem prominently and to recommend two remedies: rotation and history scrubbing.